**Q: So one of my sleepy items suddenly went wild last week, and I'm tempted to load up. How would the inventory-planner skill in Anthropic's small-business plugin handle that?**

It warns against ordering into a one-week spike. A single bulk order makes an ordinary item look like a runaway for seven days, and 60 days of cover (stock enough for 60 days of sales) sized on that rate leaves you with a pallet to look at for a year.

When the 7-day sales rate far exceeds the 28-day rate and the orders show one large sale, the skill treats it as a job rather than a trend. In its example the rates are 5.8/day and 0.4/day:

```
7-day rate is 14x the 28-day rate. Looking at the orders: one sale of 40 units
on the 9th. That is a job, not a trend. Sizing on the 28-day rate and noting
it in case that customer comes back.
```